Each spring, a farming cooperative gets soil reports from hundreds of fields, and its agent works through them one after another for far too long. The developer searches for an endpoint that would kick off parallel processing.

Claude Managed Agents (beta) handles this with dynamic workflows, and no API call starts a run. With `"workflows": {"type": "enabled"}` in a `multiagent` block of type `multiagent_20261001`, the agent can write a program that runs many agents in phases, which the server carries out in the background as a workflow run. The agent starts one when its `system` prompt says the task calls for it: work with many pieces, parallel work, or a long task that should finish sooner.

So the prompt should name bulk soil-report reviews as such a task. The developer follows the run by its phases and can read each of its threads. Amazon Bedrock doesn't accept this type.